An engineering manager inheriting an old scientific application wonders whether accounts of AI coding tools ever involve a project as large and worn as hers. Anthropic's article on onboarding Claude Code at the MacCoss Lab describes one. The lab's codebase for Skyline, its open source protein analysis software, holds 700,000+ lines of C#. A small team has maintained it for 17 years and runs 200,000+ automated nightly tests. Developers joined and left over that time, and the code absorbed their contributions. By 2024 it carried the usual burdens of a long-lived project, and certain areas had grown untouchable as developers turned over. That was the codebase to which principal developer Brendan MacLean applied his method for onboarding new developers, this time with Claude Code as the newcomer.